**If I set the Outlook send tools to `allow` in Claude Desktop, the safety classifier reviews every email instead of the user. Correct?**

Only in part. By default, Claude asks the user before each call to a send tool of the local Microsoft 365 connector (such as `outlook_send_mail` or `teams_send_chat_message`), and before `outlook_delete_event`, `outlook_respond_to_event`, or `outlook_set_vacation`. Setting those tools to `allow` in `toolPolicy` lets Auto mode's safety classifier decide instead, and that check covers tasks in Auto mode.

In a task in Manual or Accept edits mode, and in every Chat conversation, the same `allow` removes the prompt and the classifier checks nothing. This applies to every user who gets the connector entry. Tasks also offer Auto mode only if `autoModeEnabled` is `true`.